Three places support getting a two-step verification code found and filled during a browser task: the cloud browser, Claude in Chrome, and the browser built into Claude Cowork. The cloud browser is not part of Team or Enterprise plans, so only the other two apply to those plans. Anthropic listed these environments on December 18, 2026, in its changelog entry on having Claude find verification codes.